Invoices appear in the names of two of the ten tools that Claude receives when BILL is connected. One uses the verb "list", `receivables_list_invoices`, and the other uses "get", `receivables_get_invoice`. That pair makes up the whole receivables group in the BILL integration on the Claude marketplace, which sits beside a payables group and a spend group.